**How can I tell whether a background agent is stuck or just waiting?**

*One of my background agents in Claude Code has gone quiet. I'd rather not kill it if it's going to pick up again by itself.*

Look at the agent panel. Claude Code 2.1.359 (January 5, 2027) improved it for two situations: a background agent that is waiting for a usage limit, and one that has been retrying for a minute. In both, the agent began saying what is happening and when it tries again. The retry notice is tied to a minute of retrying, so an agent that has only just started retrying may not show it yet.